**Choosing which group budget a developer draws on first**

Left unconfigured, a Claude apps gateway tries a developer's pooled budgets (group-wide monthly limits) from the largest limit down, breaking ties by ascending group name. That behavior is named `default_order`. An administrator who prefers a fixed sequence can name groups in `pooled_priority_order`, and those budgets are tried as listed before any remaining ones, which follow by group name. That behavior is `priority_list`. On v2.1.319 or later, `admin.pooled_conflict_rule` in `gateway.yaml` selects between the two.

```yaml
admin:
  pooled_conflict_rule: default_order
```